The signing CA, meaning the certificate authority that signed the `tls.crt` deployed on an install, is the one to fingerprint when a Claude Enterprise MCP tunnel on release 3.0.0 or later uses your own server certificate. Its `ca.crt` is the right input file. A newer CA of yours may exist without being the signer, so don't pick a file by how recent it is. Work this out per install, starting each time from that install's deployed `tls.crt`.